**Q: Claude's Research feature: one web search, or more than that?**

More than that, on two counts. With the Research capability, Claude conducts multiple searches, and those searches run across a user's connected internal data as well as the web. Anthropic lists how Claude uses Research in this way as one of the things attendees learn in its on-demand webinar "Claude for Work: Unlocking the power of Claude with research and the Google Workspace integration." The same webinar presents the Google Workspace integration, and Anthropic's page for it names Google mail, calendar and documents as places Claude can search alongside the web.